The Claude Service partners directory, part of the Claude marketplace on claude.com, sorts its partners into three tiers named Global Premier, Preferred and Select. Each listing shows the tier that the firm holds. A listing can also carry a separate "Reseller" label alongside the tier: Classmethod, for example, appears with both the Preferred tier and the Reseller label.